A change-log entry at a wedding-venue booking company needs one line describing what the team is about to install so that Claude can call its availability tools. The developer writing it wants the date and every component version, without guessing.

What the team is installing is the MCP tunnel stack for Claude Enterprise. Anthropic released version 3.0.0 of that stack on December 15, 2026, and it had three parts. The Helm chart, named `tunnel`, was at `3.0.0`. The proxy image, named `tunnel-gateway`, was at `v1.0.0` and also ran the setup component. The tunnel client image, named `tunnel-client`, was at `v0.4.9`.

The change-log line can therefore read: "MCP tunnel release 3.0.0 of December 15, 2026: `tunnel` `3.0.0`, `tunnel-gateway` `v1.0.0`, `tunnel-client` `v0.4.9`." The developer should verify the release before deploying it.